Both Claude Platform on AWS and Microsoft Foundry (hosted on Azure) offer task budgets, the Messages API beta for advisory token totals in agentic loops, yet neither lists any Mythos model for the feature. A developer set on that family has to pick from the remaining platforms. Microsoft Foundry (hosted on Anthropic) qualifies, as do the Claude API and Claude Models on Google Cloud in either its Google managed or Anthropic managed offering. Each of them lists Claude Mythos 5, Claude Mythos 5.1 and Claude Mythos 5.2.